**Troubleshooting: "Code review not repeated — earlier findings still open"**

**Applies to:** GitHub pull requests in repositories that use Code Review, the managed Claude review service.

**Symptom:** You pushed, but no new review started, and the **Claude Code Review** check run has the title **Code review not repeated — earlier findings still open**.

**Cause:** Code Review kept the result of an earlier review. On github.com it can do this when two things are true together. First, the pull request adds and removes the same lines as before, which is the case after an empty commit, a clean merge of the base branch, or a clean rebase. Second, no one has resolved the thread of an Important finding (a bug that should be fixed before merging) since that review.

**Fix:** Either of these starts a new review:

- Push a fix for an open Important finding.
- Resolve that finding's thread on GitHub, then push again.

**If the title stays after you resolved the thread and pushed:** See whether the pull request has a **Claude Approvals** check. Resolving a thread is how you dismiss a finding, but that check may not count your resolve. When Claude Approvals reopens the thread, the title remains after your next push. In that case, push a fix, or ask someone whose resolve counts to resolve the thread and then push again.

**To get a review regardless:** Click **Re-run** on the check run, or post this comment on the pull request:

```text
@claude review
```